A clinic's administrative coordinator is told that end-of-term transition memos will be generated next week, and she wants to check beforehand that the underlying records are in place.

In Anthropic's legal-clinic plugin (repository anthropics/claude-for-legal), the `/semester-handoff` skill that writes those memos loads three things from one configuration directory:

```
~/.claude/plugins/config/claude-for-legal/legal-clinic/CLAUDE.md
~/.claude/plugins/config/claude-for-legal/legal-clinic/deadlines.yaml
~/.claude/plugins/config/claude-for-legal/legal-clinic/client-comms/[case-id]/log.md
```

`CLAUDE.md` supplies the clinic profile, semester dates, practice areas and supervision style. `deadlines.yaml` holds all active deadlines, grouped by case. Each case's `log.md` gives its communications history. Beyond that directory, the skill draws on the case files and intake summaries the clinic maintains, and on the student roster, which shows who owns what going into the handoff. Those five items are her checklist.